To learn why a named OpenSSH client, such as Git for Windows' `ssh.exe`, fails to connect Claude Desktop on Windows to an SSH host while `sshTransport` is `system-openssh`, start with the `Claude needs:` line under **View details**. That line can be absent or can mention only Microsoft's OpenSSH, and then `ssh.log` in the logs directory is the place to look. The **View details** option belongs to the card that appears when a client condition isn't met: "Ask your IT team to fix the configured SSH program".